**Q: I'm writing a test fixture for our code that reads MCP tunnels through the Admin API. What does a realistic successful response look like?**

Here is an example 200 response from Get Tunnel, `GET /v1/organizations/tunnels/{tunnel_id}`:

```json
{
  "id": "tnl_01Hx9Kp2RtQvMn3sWbYdLcF8",
  "archived_at": "2024-11-01T23:59:27.427722Z",
  "created_at": "2024-10-30T23:58:27.427722Z",
  "display_name": "Production",
  "domain": "a1b2c3d4.tunnel.anthropic.com",
  "type": "tunnel",
  "workspace_id": "wrkspc_01AbCdEfGhJkLmNpQrStUvWx"
}
```

The `type` is `"tunnel"`, and this sample tunnel is named `"Production"` with the domain `a1b2c3d4.tunnel.anthropic.com`. Timestamps such as `created_at` are strings like `2024-10-30T23:58:27.427722Z`. The object is a `BetaOrganizationTunnel`.

The fixture matches a deprecated beta endpoint of Anthropic's Admin API. That endpoint will be removed after a migration window, and `/v1/tunnels` on the Claude API supersedes it.